Six deployment names in Microsoft Foundry are recognized by Claude for Outlook. Four are Opus models (`claude-opus-4-7`, `claude-opus-4-8`, `claude-opus-5`, and `claude-opus-5-5`) and two are Sonnet models (`claude-sonnet-5` and `claude-sonnet-5-5`). Each is a model's default deployment name, and a custom name doesn't count. An IT team deploys one of these models with its name unchanged when the add-in calls the Foundry resource directly, the path called Foundry direct.